**Worked example: scheduling a sync with one tool call on the Claude API**

This trace follows a single-turn tool exchange with `claude-opus-5-6` through the Anthropic Python SDK. The list `tools` holds one definition, `create_calendar_event`, whose schema requires `title`, `start` and `end`, and offers an optional `attendees` array of emails and an optional nested `recurrence` object with `frequency` and `count`.

The client takes its key from the `ANTHROPIC_API_KEY` environment variable, so the constructor needs no arguments here:

```python
import anthropic

client = anthropic.Anthropic()
request = "Schedule a 30-minute sync with alice@example.com and bob@example.com on Monday, March 30, 2026 at 10am."

response = client.messages.create(
    model="claude-opus-5-6",
    max_tokens=1024,
    tools=tools,
    tool_choice={"type": "auto", "disable_parallel_tool_use": True},
    messages=[{"role": "user", "content": request}],
)
```

Expected output shows a `stop_reason` of `tool_use` and this tool input:

```text
{'title': 'Sync', 'start': '2026-03-30T10:00:00', 'end': '2026-03-30T10:30:00', 'attendees': ['alice@example.com', 'bob@example.com']}
```

All three required fields are filled, both addresses are in `attendees`, and `recurrence` is absent.

The program then produces the result `{"event_id": "evt_123", "status": "created"}` and makes a second request with identical `tools` and `tool_choice`. Its `messages` list has three entries so that Claude sees everything so far: the scheduling request, `{"role": "assistant", "content": response.content}`, and a user message holding the `tool_result` block that carries the result. With that second response stored in `followup`, the answer is read by block type:

```python
final_text = next(block for block in followup.content if block.type == "text")
print(final_text.text)
```

This time `followup.stop_reason` is `"end_turn"`, and the content is plain language for the user: "I've scheduled your 30-minute sync with Alice and Bob for Monday, March 30 at 10am."